Two small shops use the same social-caption tool, neither has credit, and they fail differently: the pottery studio gets a `403`, the dive shop a `402`. The tool charges Claude API usage to each shop's organization through linked billing, a beta feature of Claude Platform OAuth, where the organization's billing state decides this split.

The pottery studio linked its new organization before setting up billing. That is allowed, but until billing exists, requests return 403 `user_profile_not_billable`. The dive shop has billing set up and had no credit when the request arrived, which returns 402 `linked_organization_spend_limit_reached`.

Both shops take the same step: buy credits on the Billing page of the Claude Console, after which the developer resends the request. A purchase can take some time to apply. Seeing either code soon afterward means the developer should try again later.